**The `telemetry` mod in Claude Code**

The `telemetry` mod is one of the plugins built into Claude Code, and it implements plugin analytics as a plugin. A mod is a plugin whose behaviour lives in a hooks module that hooks the engine's events. This one hooks `telemetry.log` and `telemetry.mark`, and those hooks are what the two events do. They are built over the nouns (the parts of the `$` interface) that the mod's `engine.create` step is handed. If the engine has no `$.telemetry` of its own, the same step adds that noun so the calls exist there too:

```ts
{ ...{ telemetry }, ...beneath }
```